A developer at a freight-booking company has been asked whether the team can keep its Claude data in a bucket of its own. Her manager adds two questions before any work starts: how mature is the offering, and which paperwork covers it?

The offering is Enterprise Frontier Safeguards (EFS), whose customer-owned storage keeps a workspace's data in a bucket in the customer's own cloud account. EFS is in beta, so that is the status to report. It is available under the customer's agreement with Anthropic. Examples of such agreements are the Internal use only terms, the Commercial Terms of Service (https://www.anthropic.com/legal/commercial-terms), and the Service Specific Terms (https://www.anthropic.com/legal/service-specific-terms). She can answer that the feature is a beta and that the company's agreement with Anthropic is the place to look for its terms.